**Moving batch listing from a `for` loop to a callback in Java**

Switching Claude API batch listing to the asynchronous client changes the shape of the code. The first page arrives as a `CompletableFuture<BatchListPageAsync>`, and each batch is handed to a callback instead of being pulled in a loop. In the Anthropic Java SDK, the callback is registered with `subscribe` on the `AsyncStreamResponse` that the asynchronous `autoPager()` returns:

```java
CompletableFuture<BatchListPageAsync> pageFuture =
    client.async().messages().batches().list();

pageFuture.thenAccept(page ->
    page.autoPager().subscribe(batch -> { System.out.println(batch); }));
```